**Creating an agent works over plain HTTP. Do events and threads need a different beta value?**

*I'm new to Claude Managed Agents. `POST /v1/agents` succeeded with a header I copied from a friend, and next I want environments, sessions and the event stream.*

Keep the same one. Managed Agents is in beta, and `managed-agents-2026-04-01` enables Agents, Environments, Sessions, Events, Session Resources and Session Threads alike. An agent is the saved configuration (model, system prompt, tools), a session is a run that references it, and the session streams events back to you.

```
anthropic-beta: managed-agents-2026-04-01
```

The point where you switch values is the memory store endpoints. Those take `agent-memory-2026-07-22` in place of this header, and sending both on such a request returns a 400.